The `workspace_id` argument can't be set in an `anthropic` Terraform provider block (`anthropics/anthropic`, beta) that uses an organization-level Claude API credential, such as an `org:admin` login. A single exception exists from provider 0.2.0. An API key that is neither an Admin API key nor scoped to a workspace acts in the workspace that the argument names.

```hcl
provider "anthropic" {
  organization_id = var.organization_id
  workspace_id    = var.workspace_id
}
```